# Pairing session: finishing a setup-created CA swap on a Kubernetes MCP tunnel

Two engineers are replacing the certificate authority (CA) of a Claude Enterprise MCP tunnel. They supplied no certificate at deployment, so the setup component created the CA. They have deleted the stored CA and rerun setup on their Helm install, named `mcp-tunnel`.

**Mira:** Setup passed. What's next?

**Dan:** We prove that the stored CA signed the stored server certificate. Watch your directory, because the first line overwrites any `ca.crt` there.

```bash
kubectl -n mcp-tunnel get secret mcp-tunnel -o jsonpath='{.data.ca\.crt}' | base64 -d > ca.crt
kubectl -n mcp-tunnel get secret mcp-tunnel -o jsonpath='{.data.tls\.crt}' | base64 -d |
  openssl verify -no-CApath -no-CAstore -CAfile ca.crt &&
  kubectl -n mcp-tunnel rollout restart deployment/mcp-tunnel &&
  kubectl -n mcp-tunnel rollout status deployment/mcp-tunnel
```

**Mira:** So the restart only fires when the check succeeds. It printed `OK`. Can we test?

**Dan:** Print the CA fingerprint first and compare it with the one we recorded. If they match, we revoke nothing, recheck the procedure's conditions in `values.yaml`, and begin again at deleting the stored CA.

**Mira:** It's different.

**Dan:** Then wait until the rollout has ended and this lists no old pod: `kubectl -n mcp-tunnel get pods -l app.kubernetes.io/component=gateway`. After that, we test with a tool call.

**Mira:** How would a Docker Compose team know?

**Dan:** They rerun `docker compose logs --since 1h mcp-proxy` until `TLS certificate reloaded` shows a time after setup. With no such line after 2 minutes, they recreate the proxy and tunnel client containers. Added hosts each need a copy of the new certificate before the test.

**Mira:** Shall I get the setup token revoked now?

**Dan:** Keep it until the test passes. Then an Owner revokes every token we got for this job under **Setup tokens**, skipping any already revoked, and we delete the `tunnel-setup` Secret.